A startup founder has drafted a letter telling a competitor to stop copying her branding. No lawyer has seen it, and she does not know how to find one or what to say.

When the configured role is Non-lawyer and no attorney has reviewed the letter, the `/demand-draft` skill in Anthropic's litigation-legal plugin (claude-for-legal GitHub repository) generates a one-page brief to take to an attorney. It covers the counterparty and dispute, the demand and deadline, tone posture, FRE 408 / settlement-communication status, privilege and admission risks flagged in the pre-draft gate (the checks run before drafting), what could go wrong, and what to ask.

For finding a lawyer, the skill calls the professional regulator's referral service the fastest starting point: the state bar in the US, SRA/Bar Standards Board in England & Wales, the Law Society in Scotland, Northern Ireland, Ireland, Canada and Australia, or her jurisdiction's equivalent.